**Reading `event.tool_use_id` on every result event gives me `undefined` for some of them. Claude Managed Agents, TypeScript SDK. Why?**

Each kind of result names its call with a different field. `tool_use_id` belongs to `agent.tool_result`. For `user.custom_tool_result` the field is `custom_tool_use_id`, and for `agent.mcp_tool_result` it is `mcp_tool_use_id`.

Anthropic's reference custom tool loop switches on the event type and marks the call closed as soon as its result event appears, so no further action is taken on it:

```typescript
switch (event.type) {
  case "user.custom_tool_result":
    states.set(event.custom_tool_use_id, "closed");
    break;
  case "agent.tool_result":
    states.set(event.tool_use_id, "closed");
    break;
  case "agent.mcp_tool_result":
    states.set(event.mcp_tool_use_id, "closed");
    break;
}
```

`states` is a `Map<string, string>` keyed by call ID.